**Cache meters in an effort sweep**

Cache meters, the counts of cached tokens recorded for Claude API requests, need to be comparable across the settings of an effort sweep. To keep them so, finish the whole sample at one effort setting before the next begins, and send the requests in a stable order each time. Material differences can remain despite this. In that case the report states the mismatch openly, and the comparison leans on output-side cost.